**We use a service that claude-tag-plugins doesn't cover yet. What does adding a plugin for it involve?**

CONTRIBUTING.md in anthropics/claude-tag-plugins lists six steps:

1. Copy an existing plugin directory to start from.
2. Edit the manifest, `.claude-plugin/plugin.json`, so it has the new service's name, description and version.
3. Write `SKILL.md`, covering the connection guide, core operations, pagination and error handling.
4. Put reference docs under `references/` as needed.
5. Add executable scripts under `scripts/` if they make the skill richer.
6. Add a row for the plugin to the plugins table in the root `README.md`.

Steps four and five are conditional, depending on what the new skill needs.